**Status symbols that look different on Windows 10**

On the default Windows 10 console, and on some other legacy Windows consoles, Unicode support doesn't cover the glyphs Claude Code normally uses in MCP (Model Context Protocol) server status indicators. Statuses such as `✔ Connected` and `✘ Failed to connect` therefore appear with different leading characters. When you run `claude mcp list` in such a console, expect `√` where `✔` would be and `×` where `✘` would be.